Minute-level analysis of Claude API usage is capped at 1,440 time buckets, equal to 24 hours of one-minute intervals, and the default is 60. These limits hold for Claude Console organizations calling `/v1/organizations/usage_report/messages` in the legacy Usage and Cost API. The granularity that carries them is `1m`, passed in the query string:

```text
bucket_width=1m
```

When the integration doesn't exist yet, the beta Usage and Cost Analytics API is the recommended option.